**Q: My headless Claude Code session picked up edits to a mod mid-run. Can I stop that?**

Yes. Set the environment variable `CLAUDE_CODE_PLUGIN_DIR_WATCH` to `0`:

```
CLAUDE_CODE_PLUGIN_DIR_WATCH=0
```

The reloading you saw arrived in Claude Code 2.1.321, released November 9, 2026, which changed headless sessions to reload mods in `.claude/skills` when their files change. From that version on, an edit to a mod's files in that folder gets loaded into a running headless session unless you turn the feature off. With the variable set to `0`, the reload is disabled.